Managing matter workspaces at the practice level is a function that several plugins in Anthropic's Claude for Legal have in common. A commercial contracts team does it with `/commercial-legal:matter-workspace`, a corporate team with `/corporate-legal:matter-workspace`, and an employment team with `/employment-legal:matter-workspace`. In the commercial-legal, corporate-legal and employment-legal plugins alike, the command is called matter-workspace.